**Q: Just checking my understanding. Claude's web fetch tool is eligible for zero data retention, so nobody anywhere keeps a record of which URLs got fetched, correct?**

That conclusion goes too far. Web fetch is eligible for zero data retention (ZDR), with restrictions that apply to Covered Models, but the websites being fetched follow their own rules. A website publisher might retain request data, such as the fetched URLs and request metadata, according to its own policies. For example, if Claude uses `web_fetch` in a `/v1/messages` request to retrieve `https://example.com/article`, the publisher of that site might keep the URL and metadata about the request. How a given site handles that data is set by the publisher's policy.